Teachers using a lesson-planning assistant can reject the agent's attempt to post an assignment. A dropdown already collects their reason, such as "exam week", but the app only stores it in its own database, so the agent never learns what was wrong.

Claude Managed Agents provides a field for passing it along. A tool call awaiting permission (`evaluated_permission === 'ask'`) is refused with a `user.tool_confirmation` event whose `result` is `'deny'`. Adding `deny_message` to that event explains the refusal, and the text is surfaced back to the agent so the model knows why. With the TypeScript SDK:

```ts
await client.beta.sessions.events.send(session.id, {
  events: [{
    type: 'user.tool_confirmation',
    tool_use_id: event.id,
    result: 'deny',
    deny_message: 'Exam week: no new assignments until Monday.',
  }],
})
```

`deny_message` is optional and is used only with `result: 'deny'`, so the app should omit it when a teacher allows the post.